A CTO is writing next year's tooling plan. Her developers like the quicker responses they get from Claude Opus 5 in Claude Code, and she wants to know whether she can treat today's behavior and price as fixed. One engineer also has a bug to report.

She shouldn't treat them as fixed. Fast mode, the high-speed configuration toggled with `/fast`, is a research preview for Claude Opus 5. That status means three things: the feature may change based on feedback, its availability and pricing are subject to change, and the underlying API configuration may evolve. Console organizations also need provisioned access to use it on Opus 5.

Fast mode for Claude Opus 5.5 and Claude Fable 5.2 is available without the research preview label, so she can consider those models for the plan. The engineer should send issues or feedback through Anthropic support.